**Q: Token lifetimes for each Zoom auth method?**

The Authentication Guide in the Zoom plugin (`partner-built/zoom-plugin` in Anthropic's `knowledge-work-plugins` repository) gives these figures:

| Method | Use case | Token lifetime |
|---|---|---|
| User OAuth 2.0 | Act on behalf of users | 1 hour (refresh: 15 years) |
| Server-to-Server OAuth | Backend automation | 1 hour |
| JWT (Deprecated) | Legacy integrations | Custom |

Both OAuth methods therefore issue access tokens that last one hour. User OAuth 2.0 also has a refresh token, the credential used to obtain a new access token, and the guide lists its lifetime as 15 years. JWT has a custom lifetime rather than a fixed one, and the guide labels it deprecated and ties it to legacy integrations.